Top-level `system` renders ahead of `messages` in a Claude API prompt, and prompt caching is a prefix match in which a change invalidates everything after it. Editing `system` partway through a conversation therefore alters bytes that precede the whole history, and every previously cached turn is processed again uncached. A `role: "system"` message appended to `messages[]` lands after that history, so the cached prefix survives. The appended form is available on supporting models and platforms only; Claude Sonnet 5 does not offer it.